After moving a meal-planning assistant from Claude Sonnet 4.5 to Claude Sonnet 4.6, a developer finds that long chats use up context faster, although the request code changed only in the model name.

A per-model default on the Claude API can explain this. When a request doesn't include the `clear_thinking_20251015` context editing strategy, the treatment of earlier `thinking` blocks depends on the model class:

| Class | Keeps all prior thinking | Keeps thinking only for the turn in progress |
| --- | --- | --- |
| Opus | Claude Opus 4.5 and later | Claude Opus 4.1 and earlier |
| Sonnet | Claude Sonnet 4.6 and later | Claude Sonnet 4.5 and earlier |
| Haiku | Claude Haiku 5.5 and later | Claude Haiku 4.5 and earlier |
| Fable and Mythos | All models | None |

The upgrade crossed the Sonnet boundary. To clear more on Claude Sonnet 4.6, the developer adds `clear_thinking_20251015` (beta, header `context-management-2025-06-27`) and sets `keep`.